**Mixing deferred and immediate members in one toolset**

A developer might want one browser action in context from the start and the others loaded on demand. The Claude API does not allow that split: enabled members must agree on whether they are deferred, and a discovery through tool search brings in all enabled members together. The cause is that the toolset defers and expands as a single unit. This applies to `defer_loading` in the `configs` of both `browser_toolset_20260801` and its computer use counterpart, `computer_toolset_20260801`.